**Where are my organization webhook endpoints stored, and does my own encryption key cover them?**

Anthropic keeps them in your organization's default workspace. This applies to organization webhooks, a Claude API beta managed through the Admin API under `/v1/organizations/webhooks`, where an endpoint is a URL that receives events about your organization.

Coverage depends on that workspace. If the default workspace uses a customer-managed encryption key, Anthropic uses it to encrypt three values of an endpoint: the `name`, the `description`, and the signing secret that you use to verify deliveries. Other fields, such as `url`, aren't encrypted with your key. Endpoints created before your key took effect keep those values under Anthropic's key until a later request encrypts them.